Citations with higher fabrication risk should be checked before a deposition, and Anthropic's claude-for-legal litigation-legal plugin marks them `[web search — verify]` or, when recalled from training data, `[model knowledge — verify]`. Authorities retrieved through a research connector are labeled `[Westlaw]`, `[CourtListener]`, `[Trellis]`, `[Descrybe]` or with the MCP tool name, while `[user provided]` identifies cites from the partner or senior associate. Document citations by Bates or production number retain their native source. Every rule reference, case cite and authority needs a tag that is never stripped or collapsed, under the source attribution rule of the `deposition-prep` skill.